The Claude Tag Slack Channels endpoints belong to the beta, organization-level part of the Claude API and cover five operations on Slack channels used with Claude Tag. Set Up and List share the collection path, while Get, Update and Remove address one channel by its identifier, `{id}`.

```
POST   /v1/organizations/claude_tag/slack_channels        Set Up
GET    /v1/organizations/claude_tag/slack_channels        List
GET    /v1/organizations/claude_tag/slack_channels/{id}   Get
POST   /v1/organizations/claude_tag/slack_channels/{id}   Update
DELETE /v1/organizations/claude_tag/slack_channels/{id}   Remove
```

Update uses POST on the channel's own path.